The Claude API needs to know which spend limit increase request to fetch, and it learns this from an ID written into the URL path. For the beta endpoint Get Spend Limit Increase Request, that ID is a string appended after `/v1/organizations/spend_limit_increase_requests/`. The parameter that holds it is called `spend_limit_increase_request_id`, and the endpoint has no other path parameter.